Lena runs a small web agency and wired Claude Code to push a preview deployment after edits. Each push takes minutes, and Claude sits still until it ends. She has started switching the automation off during busy afternoons.

The waiting happens because, on most events, Claude Code hooks block Claude's execution until they complete. For long-running tasks like deployments, test suites, or external API calls, the answer is an async hook. Adding `"async": true` runs the hook in the background while Claude continues working:

```json
{
  "type": "command",
  "command": "/path/to/deploy-preview.sh",
  "async": true
}
```

The `async` field is only available on `type: "command"` hooks, which run a shell command, so Lena couldn't use it on a prompt or agent hook. An async hook also can't block or control what Claude does, which suits a preview deployment.